**Q: Before I start the synthesis step in the Bio-Research plugin's scientific-problem-selection skill, which documents do I need in hand? I assume all seven earlier ones are mandatory.**

Six are always collected, but the seventh is conditional. Phase 1 of Skill 8 (Integration and Synthesis) gathers the Problem Ideation Document from Skill 1, the Risk Assessment Matrix from Skill 2 and the Impact Assessment Document from Skill 3. It also collects the Parameter Strategy Document from Skill 4, the Decision Tree Map from Skill 5 and the Adversity Playbook from Skill 6. The Problem Inversion Analysis from Skill 7 is included only if applicable.